Priya, a backend engineer, picks up the pager on Monday after a week spent on feature work. She has no idea what broke while she was busy and does not want to scroll through seven days of chat.

Anthropic's On-Call Kit (anthropics/oncall-kit), a reference implementation that puts Claude in a team's incident channel, covers this with its `handoff` skill at `skills/handoff/SKILL.md`. A skill is a markdown instruction file that tells Claude how to do one job. This one tells Claude to write the weekly on-call handoff: everything the incoming on-call needs, triage-ready, posted to the channel at the shift boundary.

The skill is used when the weekly routine fires. It also applies when someone asks for a handoff or a shift summary, so Priya's outgoing teammate can simply ask Claude to "catch the next on-call up".